Whenever a freelance editor joins her podcast team's Slack channel as a guest, Dana types a reminder that Claude will behave differently for a while. She types another when the editor leaves.

Claude Tag already posts these messages. When **How should Claude work in channels with guests** is set to **Restrict** (Claude doesn't reply) or **Channel only** (it replies with channel-only access), Claude posts a short notice as the first guest joins a channel where it had been replying. The notice says how it responds while guests are present. When the last guest leaves, a second notice says it's back to the channel's usual setup. Members don't have to infer the change from silence or a different answer.

Claude doesn't post these notices in a channel shared across workspaces or with another company, so Dana's reminders are still useful there.